**One-liner to call a tool on a remote MCP server and feed it to jq?**

*HTTP server, tool is `get_weather`, argument is a city. Using the MCP Inspector.*

Use the MCP Inspector's CLI client with the server's URL, the HTTP transport and JSON output:

```bash
npx @modelcontextprotocol/inspector --cli https://api.example.com/mcp --transport http \
  --method tools/call --tool-name get_weather --tool-arg city=Boston --format json | jq .result
```

Here `--method tools/call` makes it a tool call, `--tool-name` selects `get_weather`, and `--tool-arg city=Boston` supplies the argument. `--format json` produces output that jq can read, and `jq .result` pulls out the result. Swap in your own URL in place of `https://api.example.com/mcp`.